**Q: Best width-to-height proportions for a time series?**

Wider than tall, at an aspect ratio of 3:1 to 2:1. That is the recommendation of the data-visualization skill in Anthropic's Data Analyst plugin, found in the GitHub repository anthropics/knowledge-work-plugins. Aspect ratio here is width relative to height, so a chart 4 inches tall would be between 8 and 12 inches wide. The range applies to time-series charts, such as a line chart of a metric by date. Comparison charts are treated differently: the skill says they can be squarer.